Ruth manages a small veterinary practice and has a rule about new software: she waits until it is out of beta before she asks her staff to depend on it. She had heard of an AI helper for the practice's email and wanted to know whether it had reached that stage, and whether her paid Claude plan covered it.

Anthropic's Claude changelog answers both questions. It announced that Claude for Outlook, the Claude add-in for an Outlook inbox and calendar, had left public beta and become generally available. The add-in is available on all paid plans, so Ruth's plan qualifies whichever paid plan it is. Her beta rule no longer stands in the way of trying it.